With an AWS access key, secret key, session token, region and workspace identifier at hand, a developer can run a deployment immediately. The keys go in `--user`, `--aws-sigv4` signs the POST, and the token and workspace travel as headers beside the version and beta headers:

```bash
curl https://aws-external-anthropic.$AWS_REGION.api.aws/v1/deployments/$DEPLOYMENT_ID/run \
    -X POST \
    -H 'anthropic-version: 2026-10-21' \
    -H 'anthropic-beta: managed-agents-2026-04-01' \
    --aws-sigv4 "aws:amz:$AWS_REGION:aws-external-anthropic" \
    --user "$AWS_ACCESS_KEY_ID:$AWS_SECRET_ACCESS_KEY" \
    -H "x-amz-security-token: $AWS_SESSION_TOKEN" \
    -H "anthropic-workspace-id: $ANTHROPIC_AWS_WORKSPACE_ID"
```

That is the beta Run Deployment Now call on Claude Platform on AWS.